**Minimal Python example of adaptive thinking?**

*First time using the Anthropic Python SDK. How do I let Claude decide how much to reason and print only the answer?*

Create a client, pass `thinking={"type": "adaptive"}` to `client.messages.create`, and filter the response blocks by type. This example calls Claude Opus 5.6:

```python
import anthropic

client = anthropic.Anthropic()

prompt = (
    "A monthly report skips February in some years. "
    "What should I check in the date logic?"
)

response = client.messages.create(
    model="claude-opus-5-6",
    max_tokens=16000,
    thinking={"type": "adaptive"},
    messages=[{"role": "user", "content": prompt}],
)

for block in response.content:
    if block.type == "text":
        print(block.text)
```

Adaptive thinking lets Claude decide per request whether to think, so `response.content` may or may not contain a thinking block. The check `block.type == "text"` prints the answer in both cases.